A Claude Tag heads-up, the Slack warning posted at 75% and 90% of a monthly spend limit, appears at the top level of the channel Claude was working in when usage crossed the threshold. Everyone in that channel sees it, not only the people in the thread that triggered it. Usage in a one-to-one DM with Claude doesn't post a heads-up.